The review-issue command in anthropics/claude-cookbooks (`.claude/commands/review-issue.md`) declares its tools in an `allowed-tools` line in its frontmatter, the metadata block at the top of the file:

```
allowed-tools: Bash(gh issue view:*), Bash(gh issue list:*), Bash(gh issue comment:*), Bash(gh issue edit:*), Bash(gh issue close:*), Read, Glob, Grep, AskUserQuestion
```

Five entries are Bash patterns for GitHub CLI (`gh`) issue subcommands: view, list, comment, edit and close. The remaining four entries are Read, Glob, Grep and AskUserQuestion.